**Four tool calls, 56 seconds, one API turn**

In the Claude Cookbook's demo run of its Python agentic search harness, set to `claude-sonnet-5-5`, one research question used 4 code-execution tool calls and 56 seconds yet needed only one turn of the client loop. Usage was reported as 130 input tokens, 3,842 output tokens and 39,703 tokens read from the prompt cache. The several rounds of writing and executing search code all happened behind one streamed Messages API request, which is possible because the tools are server-side tools that iterate inside the call.